**Will I get an email or a red status if our customer-owned EFS bucket breaks?**

Don't count on either to warn you. For customer-owned storage in Enterprise Frontier Safeguards (EFS, in beta), the way to notice a failure is to watch for new objects under `slab/`, the folder where arriving objects show that Sealed Safety Data is reaching your bucket. The bucket's status is a weak signal, since the Admin API's `status.healthy` field can remain `true` after the bucket stops working.

Once you notice a failure, tell your Anthropic account team as soon as you can. Failed writes are retried only for a limited time.